Which ceiling should a container-loading optimizer put on its planning model the first time around? The developer has no usage history and would otherwise pick a round number at random.

For Claude's advisor tool (beta, `advisor_20260301` on the Messages API), where an executor such as Claude Sonnet 5.6 consults an advisor such as Claude Opus 5.6, begin with `max_tokens: 2048` on the tool definition. Anthropic's hard reasoning benchmark gave these results against an unset cap:

| Cap | Mean advisor output tokens | Reduction | Truncated |
| --- | --- | --- | --- |
| 2048 | ~630 to 840 | about 7x | ~0% |
| 1024 | ~370 to 480 | about 10x | ~10% |

At 2048 no quality degradation was detectable. Each configuration had n = 40, and accuracy differences among all of them were within noise, so confirm the choice on real loading jobs.